# Schema note: storing Claude Academy enrollments in a relational table

A team that mirrors Claude Academy enrollments from the Admin API into SQL has to decide which columns allow nulls and which values stay open-ended. An enrollment (`type` is `academy_enrollment`) is one member's record for one course.

```sql
CREATE TABLE academy_enrollments (
  id              TEXT PRIMARY KEY,  -- acen_01JABCDEFGHXYZ
  actor_type      TEXT NOT NULL,
  user_id         TEXT,
  email_address   TEXT,
  course_id       TEXT,              -- acco_tk9do23ky8ac
  course_title    TEXT,
  status_type     TEXT NOT NULL,
  completed_at    TIMESTAMP,         -- all times are UTC
  created_at      TIMESTAMP,
  updated_at      TIMESTAMP,
  badge_issued_at TIMESTAMP
);
```

**Actor columns.** The `actor` object says whose enrollment it is. Members have `actor.type` equal to `user_actor`, but Anthropic can introduce more types, and only `user_actor` supplies `user_id` and `email_address`. Both columns are therefore nullable. Join to people on `user_id`, which matches the ID from the Admin API's List members call. The email is the member's verified address and is `null` when they have none.

**Course columns.** Group by `course_id`. The `course_title` is the English title and is `null` when the course isn't offered to your organization. Since a member has at most one enrollment in a course, the pair of `user_id` and `course_id` identifies a member's row.

**Status column.** Store text instead of a closed enum. The current values are `enrolled` (no lesson started and no quiz taken on Claude Academy), `in_progress` (a lesson started or a quiz taken), `completed` (final) and `withdrawn`. Anthropic can add statuses, and queries should count an unfamiliar one as not completed.

**Badge column.** A `null` in `badge_issued_at` means that the member doesn't have the course's badge. Otherwise it holds the time they got it.